**Q: Which permission lets a script actually submit our reply to a Safety Case? Do I request it from someone?**

The scope is `write:compliance_review_cases`, and there is nothing to request or select. On Claude Platform, a Console Admin API key created while the beta Safety Cases API is available to your organization receives two scopes automatically:

| Scope | Allows |
| --- | --- |
| `write:compliance_review_cases` | Responding to a Safety Case |
| `read:compliance_review_cases` | Listing and reading Safety Cases and Safety Notices |

Timing decides whether a key has them. A key made before the API became available to your organization never picks up this access, so have an organization admin create a new Console Admin API key in that case.